Sending an email or a Teams message through the Microsoft 365 connector cannot be approved once and for all in Claude for Outlook. Many connector actions can be cleared in advance with an "Always allow" button, but these belong to a group that needs the user's consent on every occasion, and the button is absent. A user can recognize such an action by the text on its approval card: "This tool requires your approval each time it is used."